A game studio keeps a spreadsheet of prompt sizes for its character dialogue generator, with one column per model. The team is adding columns for several Claude Fable and Claude Mythos versions and expects to measure every prompt six times.

One measurement covers all of them. A tokenizer is what splits text into tokens, and these six models share the one introduced with Claude Opus 4.7: Claude Fable 5.2, Claude Mythos 5.2, Claude Fable 5.1, Claude Mythos 5.1, Claude Fable 5, and Claude Mythos 5. A prompt therefore counts the same on each.

The studio can call Claude's token counting endpoint (`client.messages.count_tokens` in Python) with `model="claude-fable-5-2"` and use that `input_tokens` value for all six. Columns for models before Claude Opus 4.7 stay separate, since the shared tokenizer counts roughly 30 percent higher than those models do.